A developer at a news-summarizing service asks for last week's token usage on one Claude model. The report comes back with no usage and no complaint, although the service ran all week.

The first thing to check is the spelling. In Claude Platform's Usage and Cost Analytics API (beta), most dimensions available for grouping also have a matching list filter, such as `models[]` for `model`. A misspelled model name in that filter matches nothing, and the API returns no error.

Filters work whether or not the request groups results, so `models[]=claude-sonnet-5` needs no `group_by[]=model` beside it. To confirm the exact name, the developer can drop the filter and group by model with the Python SDK:

```python
client = anthropic.Anthropic()

rows = client.beta.organization.analytics.usage.list(
    starting_at="2026-09-01T00:00:00Z",
    ending_at="2026-09-08T00:00:00Z",
    group_by=["model"],
)

for row in rows:
    print(row.group.model)
```